**Headers of List organizations**

`anthropic-version` and `x-api-key` are the two headers listed for `GET /v1/compliance/organizations`, the Compliance API endpoint in the Claude API that lists organizations under the parent organization. Both take string values. They differ in that `x-api-key` is marked optional and `anthropic-version` is not. A version header for this endpoint looks like this:

```
anthropic-version: 2026-10-21
```